**`any` and `tool`: the forcing pair**

`any` and `tool` are the two `tool_choice` types in the Claude Messages API that make Claude call a tool, so neither permits a reply without a call. They differ in who selects it:

```python
tool_choice={"type": "any"}                         # Claude picks the tool
tool_choice={"type": "tool", "name": "send_email"}  # you name it; others not allowed
```

Both types return a 400 error on Claude Fable 5.2 and 5.1, Claude Mythos 5.2 and 5.1, Claude Opus 5.6 and 5.5, and Claude Sonnet 5.6 and 5.5, whatever the thinking settings. Other models accept them, though not together with manual extended thinking (`thinking: {type: "enabled"}`), which returns an error.